`onLiveStreamStatusChanged` is the live stream callback of `IZoomVideoSDKDelegate`, the C++ event interface of the Zoom Video SDK for Windows. Incoming live streams have five further callbacks. The bind, unbind, start and stop responses share the parameters `(bool bSuccess, const zchar_t* strStreamKeyID)`, while `onIncomingLiveStreamStatusResponse` pairs `bSuccess` with a vector of `IncomingLiveStreamStatus`. The Windows API reference in the partner-built Zoom plugin of Anthropic's knowledge-work-plugins repository declares them as shown.

```cpp
virtual void onLiveStreamStatusChanged(IZoomVideoSDKLiveStreamHelper* pLiveStreamHelper,
                                      ZoomVideoSDKLiveStreamStatus status) = 0;
virtual void onBindIncomingLiveStreamResponse(bool bSuccess, const zchar_t* strStreamKeyID) = 0;
virtual void onUnbindIncomingLiveStreamResponse(bool bSuccess, const zchar_t* strStreamKeyID) = 0;
virtual void onStartIncomingLiveStreamResponse(bool bSuccess, const zchar_t* strStreamKeyID) = 0;
virtual void onStopIncomingLiveStreamResponse(bool bSuccess, const zchar_t* strStreamKeyID) = 0;
virtual void onIncomingLiveStreamStatusResponse(bool bSuccess,
                                                IVideoSDKVector<IncomingLiveStreamStatus>* list) = 0;
```